**`ccr_agent_proxy_profile_updated` and other events that omit text**

`ccr_agent_proxy_profile_updated`, the Activity Feed event for a change to a Claude Tag Bundle, can report that the Bundle's instructions changed, yet it doesn't include their text. Credential events (`ccr_agent_proxy_credential_`) and rule events (`ccr_agent_proxy_rule_`) have omissions of their own: none of them contains a secret, the text of a path prefix, or the text of a path pattern. The Claude Tag API is in beta and is open only to Claude Enterprise organizations.